After a walkthrough of the admin settings, a data analyst named Ben has made his change and saved it. He has no idea whether the running agent actually received it.

The `config-guide` skill, part of the `claude-tag-troubleshoot` plugin for @Claude (the agent that responds when tagged in Slack), includes a follow-up for this moment. Once Claude has explained configuration, it can suggest that the user run the `debug-plugins` skill in a **new** Slack thread, to confirm the change took effect inside the container.

`debug-plugins` is the plugin's in-container diagnostic: it inspects mount directories, the launch command and startup logs to see which configured plugins and skills loaded, which failed, and why. Ben opens a new thread and runs:

```
/claude-tag-troubleshoot:debug-plugins
```

The short form is `/debug-plugins`. It reports findings with specific fixes.